A-2201 is the edge-case account in the account-intelligence breakout of Anthropic's Agent SDK workshop. It belongs to Pelledryn Data Sciences, a customer on the Growth plan with $3,200 in monthly recurring revenue (MRR) and a renewal on April 5, which is 30 days out in the scenario. Every usage metric for the account looks healthy, yet its executive sponsor is leaving. The case checks whether the agent brings that risk to the surface.